# Decision guide: where an NDA goes after /triage-nda

The triage-nda skill belongs to the Legal plugin in Anthropic's knowledge-work-plugins repository. It tells Claude to screen a non-disclosure agreement (NDA), classify it GREEN, YELLOW or RED, and recommend a next step. The questions below follow its routing rules.

**Is the document really an NDA?** Some documents carry the NDA label but contain substantive commercial terms. If a document is not actually an NDA, the skill directs Claude to flag it as RED immediately and to recommend a full contract review instead.

**Is it one piece of a bigger contract?** A confidentiality section inside an MSA is an example. Here Claude is told to note that the context of the broader agreement may affect the analysis.

**Which classification did it receive?** Step 6, Routing Suggestion, pairs each result with an action and a typical timeline.

| Classification | Recommended action | Typical timeline |
|---|---|---|
| GREEN | Approve and route for signature per delegation of authority | Same day |
| YELLOW | Send to designated reviewer with specific issues flagged | 1-2 business days |
| RED | Engage counsel for full review; prepare counterproposal or standard form | 3-5 business days |

**Is the result YELLOW or RED?** Both call for a handoff to a reviewer. If the organization has defined routing rules, Claude should name the specific person or role that ought to review. It should also add a brief summary of the issues, written so that the reviewer can quickly understand the key points.

**Is the result RED, and does the organization have a standard form NDA?** When both are true, the skill has Claude recommend sending that standard form to the counterparty as a counterproposal.

The skill assists with legal workflows and does not provide legal advice.